When Claude Haiku 4.5 arrived on October 15, 2025, Anthropic presented it as its fastest and most intelligent Haiku model, with near-frontier performance. The launch named three settings for which the model was ideal:

- Real-time applications
- High-volume processing
- Cost-sensitive deployments requiring strong reasoning

The superlatives described Claude Haiku 4.5 as of that launch date.